Web search, file uploads, and connectors are missing from one place in Claude where you might look for them: analytics chat, the Enterprise plan tab for questions about an organization's usage. That tab deals only with the organization's usage data. A request on another subject gets a suggestion from Claude to open a regular conversation.